A technology reporter on deadline sees two model names in one Anthropic announcement and wonders whether she is writing about two separately built systems, and whether her readers could sign up for either one.

They are one underlying model offered in two forms. Anthropic says Claude Mythos 5, whose model ID is `claude-mythos-5`, is the same underlying model as Claude Fable 5 (`claude-fable-5`), with safeguards lifted in specific areas. The lifting is limited to those areas, so writing that Mythos 5 has no safeguards would misstate what Anthropic said.

The audiences differ too. Claude Mythos 5 goes to participants in Project Glasswing, while Claude Fable 5 is the version Anthropic made safe for general use and opened to all customers. Her accurate summary: a shared model, with Mythos 5 for Project Glasswing participants and Fable 5 for customers generally.